**Would a 200 MB request be accepted?**

The answer depends on the endpoint. On the first-party Claude API, 200 MB is under the Batch API's 256 MB maximum and the Files API's 500 MB maximum, but over the 128 MB allowed by both the Messages API and the Token Counting API. Size is measured in bytes against the limit of the endpoint being called. Going past that limit yields status 413 with the type `request_too_large`.